Kofi, an agronomist, works on the same soil dataset all day and would like it to stay loaded longer. He wants Claude's analysis code to execute on his laptop instead of in the cloud.

Claude Science can run code on his own computer through the Claude desktop app. He goes to **Science** in the sidebar and, under **Your computer**, turns on **Let Claude Science run code on this computer**. If his sidebar has no **Science** entry, he looks in **Settings > Capabilities**.

On a Mac or Windows PC, code then runs in a virtual machine by default. On Linux, the switch runs code directly in a sandbox, where files are less protected than in a virtual machine. Linux needs app version 19.28495 or later, kernel 5.14 or later, and on Team and Enterprise plans an Owner's permission.